**Does Anthropic maintain the URL rules for browser agents, or is that on us?**

It's on you. With the beta browser toolset in the Python and TypeScript SDKs, you write the URL policy, the function that allows or refuses each `navigate` URL, and you're responsible for making it production ready. The published example isn't production grade.

Among other things, your version must handle hostnames and URLs that come from page content, because an attacker can choose them. Some traffic bypasses the policy entirely: links Claude clicks, forms it submits, redirects, and the requests a page makes on its own. Only your driver, the code operating the browser, sees those. Intercept them there and check each request with the same rules the policy uses, calling one shared function so you write the rules once.